When a signed-in user of a Claude connector calls a tool that their token has too few scopes for, the MCP server can have Claude re-authenticate them instead of failing the call. This is scope step-up. A forbidden status alone isn't enough, since Claude presents a `403` without the right challenge as a terminal error. The status has to arrive together with a specific header value:

```http
WWW-Authenticate: Bearer error="insufficient_scope"
```

Only a `403` paired with the `insufficient_scope` challenge causes re-authentication.